**Q: Is the Entra JWT itself what I send when I call Claude, or is there another hop?**

There is one more hop. Under Workload Identity Federation (WIF), an Azure workload first gets a JSON Web Token (JWT) from Microsoft Entra ID. It then presents that JWT to Anthropic at `POST /v1/oauth/token` and receives an Anthropic access token in return. You can recognize this second token by its form, `sk-ant-oat01-...`, and it is short-lived.

The Anthropic access token is the credential your workload uses to call Claude. The Entra-issued JWT is what the workload trades in to obtain it. So two tokens are involved at runtime: one from Microsoft Entra ID and one from Anthropic.